**Setting up the sandbox for Claude Managed Agents**

*Where does the agent's code actually run, and how do I configure that? Also, can it be on our own servers?*

That's the job of an environment, which defines the sandbox where the agent runs. Claude Managed Agents (beta) lets you create an Anthropic-managed cloud one from the Python SDK:

```python
from anthropic import Anthropic

client = Anthropic()

environment = client.beta.environments.create(
    name="quickstart-env",
    config={
        "type": "cloud",
        "networking": {"type": "limited", "allow_package_managers": True},
    },
)

print(f"Environment ID: {environment.id}")
```

Here `"type": "cloud"` picks the cloud sandbox, and the `networking` object selects `limited` access with package managers allowed. You later pass `environment.id` as `environment_id` when starting a session. As for your own servers, yes: the alternative to a cloud environment is a self-hosted sandbox, which runs tools on your own infrastructure.